**What the compliance feed keeps about a new workspace's tags**

Tag keys and values never appear in the Claude Compliance API's record of a workspace being created, so a reviewer cannot recover them from that activity. What the feed at `GET /v1/compliance/activities` does offer is the number of tags that the workspace started with. That number sits in `tag_count`, an optional and nullable numeric field of the `PlatformWorkspaceCreated` object, whose activity type is `platform_workspace_created`.